Anthropic splits example code between two GitHub repositories by format: notebook demos stay in anthropics/claude-cookbooks, while runnable apps go in anthropics/claude-quickstarts. The self-hosted sandboxes examples for Claude Managed Agents are apps that a developer runs, so that rule took them out of the cookbooks. Someone who remembers them at `managed_agents/self_hosted_sandboxes` in claude-cookbooks will now find them under `managed-agents/self-hosted-sandboxes` in claude-quickstarts, with hyphens in the path where the old one had underscores.